**I keep seeing "Amazon Bedrock" and "Amazon Bedrock (bedrock-runtime)" as separate entries. Does it matter which one I'm on if I want Claude's tool arguments to stream in early?**

For this feature, the answer is identical on both. Fine-grained tool streaming, where a tool's input goes to your client as Claude generates it rather than after the server buffers and validates it, is supported on Amazon Bedrock and on Amazon Bedrock (bedrock-runtime). In each case it comes through the Messages API with status Available, and it covers all models. To use it, add `"eager_input_streaming": true` to the user-defined tool and make the request a streaming one. Because validation is skipped, your code should expect that the assembled input might not parse as JSON.